Two IDs go in and one comes out when an agent is set to work in Claude Managed Agents (beta). The inputs are `agent.id`, passed as `agent`, and `environment.id`, passed as `environment_id`. The output is `session.id`, which the later calls for streaming and sending events take as their first argument. The Python SDK method that does this is `client.beta.sessions.create`:

```python
session = client.beta.sessions.create(
    agent=agent.id,
    environment_id=environment.id,
    title="Fibonacci script",
)
```